**`order` and `created_at`: the two parameters that can invalidate a cursor**

`order` and the `created_at` filter are the parameters to watch while paging through `GET /v1/sessions` in Claude Managed Agents (beta). A `page` cursor encodes the `order` (`asc` or `desc`) of the request that produced it, and sending it with the other direction returns a 400 error. Changing a `created_at` filter returns the same error when the new filter excludes the cursor's position. Everything else, including `limit` and the remaining filters, may change from one paginated request to the next.